The Bundle repositories endpoints of the Claude Tag API (beta, Claude Enterprise only) read and replace the GitHub repositories that a Claude Tag Bundle grants to Claude in Slack. They suit three jobs: keeping a version-controlled list of the repositories Claude can use from Slack, granting or removing a team's repositories from a pipeline, and letting Claude read a repository but not write to it. A one-time change is made by editing the Bundle in claude.ai.